A bike-share operator drafts station-outage notices with Claude from a Ruby job built on `Anthropic::AWSClient`. Its gateway still looks for the key in `x-api-key`, but the Ruby SDK for Claude API version `2026-10-21` sends `api_key:` and `ANTHROPIC_AWS_API_KEY` as `Authorization: Bearer <key>`. The developer copied a fix from a project that uses `Anthropic::Client`, where a middleware (a lambda that rewrites each outgoing request) goes into the constructor.

That placement doesn't carry over, because `Anthropic::AWSClient` takes no `middleware:` argument. The lambda itself stays the same:

```ruby
send_x_api_key = lambda do |req, nxt|
  next nxt.call(req) unless req.headers["authorization"] == "Bearer #{api_key}"
  nxt.call(req.with(headers: {**req.headers.except("authorization"), "x-api-key" => api_key}))
end
```

Each request then has to include it:

```ruby
request_options: {middleware: send_x_api_key}
```

The lambda's first line leaves alone any request that doesn't carry the key, such as one redirected to another origin.